**Q: On Windows I can still hand Claude Code a UNC share as an extra directory, correct? I assumed any path I can browse would work.**

That assumption no longer holds. Since Claude Code 2.1.257, all three ways of adding a directory refuse network paths: the `--add-dir` flag, the `/add-dir` command, and the `additionalDirectories` setting. The refused paths are UNC shares and `/net/<host>` automounts. Claude Code shows a message and refuses before touching the path. On Windows, the way to reach that network location is to use a mapped drive letter in place of the UNC path.